**Q: Payroll is what keeps me up at night. Will the business-pulse skill in Anthropic's Small Business plugin tell me when the next run is and roughly how much it'll be?**

It will if Gusto is connected. The business-pulse skill includes a Payroll section that reports the next payroll run, giving both its date and its expected amount. Claude gets these from Gusto's `list_payrolls` / `list_pay_periods` tools. The skill treats that run as the week's biggest cash commitment. If Gusto isn't connected, the Payroll section is left out of the report entirely, so you would not see a next-run date or amount there.